`input_schema`, the JSON Schema that describes a tool's inputs, has no place in a declaration of the Claude API's bash tool or text editor tool. The model already has the schemas for `bash_20250124` and `text_editor_20250728` built in, and they cannot be modified, so `type` and `name` identify the tool:

```json
{"type": "bash_20250124", "name": "bash"}
```

Writing a custom tool and calling it `"bash"` does not work around this limit. The result is a user-defined tool, which lacks the built-in behavior.